`component_action` is the new client-to-server WebSocket message in the UI State and Components Specification, the design spec for the email agent demo in anthropics/claude-agent-sdk-demos. A component, meaning a React component that renders UI state in the chat, sends it when it triggers an action. Besides `type`, the message holds three strings (`instanceId`, `actionId` and `sessionId`) and a `params` record. In TypeScript:

```typescript
{
  type: 'component_action',
  instanceId: string,
  actionId: string,
  params: Record<string, unknown>,
  sessionId: string
}
```